Looking for a place to put the repository URL while defining an agent leads nowhere, because Claude Managed Agents (beta) mounts GitHub repos per session. The agent's ID, an `environment_id`, the vault holding the GitHub MCP OAuth credential and the `github_repository` entry all come together when the session starts. The call that receives them is `client.beta.sessions.create`, here in Python with the `main` branch checked out:

```python
import os

session = client.beta.sessions.create(
    agent=agent.id,
    environment_id=env_id,
    vault_ids=[vault_id],
    resources=[{
        "type": "github_repository",
        "url": "https://github.com/owner/repo",
        "authorization_token": os.environ["GITHUB_TOKEN"],
        "checkout": {"type": "branch", "name": "main"},
    }],
)
```